### Ugly prompt, expensive prompt?

*New here. Our Claude agent's opening prompt is dated and full of rituals, and everyone agrees it's bad. Can I promise savings from rewriting it?*

Hold the promise until you have measured. An audit tells you what is wrong with a prompt, while only measurement tells you what those flaws cost. One measured case looked much like yours: an opener that forced plan files, a re-read after every edit and a full test suite after every change. Removing that ritual seemed an obvious cost win, and the point prediction was a cut of about 32%. The cleaned opener saved nothing. That is a single case, so run your rewritten prompt on your own eval and compare costs.